**"Getting started with Claude in Excel" tutorial**

"Getting started with Claude in Excel" is a tutorial in the Tutorials area of Claude Academy. It is something to watch, and its listed length is 7 minutes. The subject is Claude for Excel, the Anthropic product for using Claude with Excel workbooks. Its summary line tells learners that Claude understands their entire workbook, from nested formulas to multiple tab dependencies, and the tutorial page also carries a prompt to install Claude for Excel.